**Q: I assumed the Teams and Enterprise plans only covered the Claude chat website, and that Claude Code needed its own separate account. Do we need both?**

No separate account is needed. With Claude for Teams or Claude for Enterprise, team members get access to both Claude Code and Claude on the web. The organization also gets centralized billing and team management. Anthropic describes these two plans as the best experience for organizations using Claude Code and recommends them for most teams.

A developer on one of these plans installs Claude Code and logs in with the claude.ai account that the team admin invited. Claude for Teams suits smaller teams, while Claude for Enterprise suits larger organizations with security and compliance requirements.